**`--app-info` in the MCP Inspector CLI**

`--app-info` reports whether a tool ships an MCP App UI, meaning its `ui://` resource, CSP and permissions, without calling the tool. A pipeline can use the report to decide whether it needs a browser before invoking anything. With `--method tools/call` and `--tool-name`, the MCP Inspector CLI prints one JSON line for that tool. `<server>` stands for the server target.

```bash
mcp-inspector --cli <server> --method tools/call --tool-name my_tool --app-info
# {"hasApp":true,"toolName":"my_tool","resourceUri":"ui://...","csp":{...},"permissions":{...}}
```